**Blanket approval is the wrong cure for stuck tool calls**

Approving every pending call would unblock a client following dynamic workflow runs in Claude Managed Agents (beta), but it would make `always_ask` behave as always allow. The safe branch answers each waiting `agent.tool_use`, `agent.mcp_tool_use` or `agent.custom_tool_use`, denying when nobody is present. Unanswered, such calls wait without limit. Permitted custom tool calls differ: the client replies immediately, and if the server rejects the reply with a 400, it logs that and carries on. The field separating the cases is `evaluated_permission`, with the values `ask` and `allow`.